Finance at a drone-mapping startup asks how much of last month's Claude activity came from engineers coding with Claude Code. The team lead clicks through the Claude Console looking for a page devoted to the coding tool, then considers scripting a report from an analytics endpoint.

Because the startup uses Claude Platform on AWS, neither route is open. Claude Code usage there appears in the general usage view rather than on a dedicated screen, so the general view is where the team lead should look. The Claude Code Analytics API is not currently available on this platform, which rules out the scripted report.

One related gap affects planning. The Claude Code workspace with automatic rate limits is also not available on Claude Platform on AWS, so the team shouldn't count on that workspace to set limits for its engineers.